If you want a specialist in Claude Code that has a prompt and tool set of its own, define a subagent by writing a Markdown file in `agents/`. Memory that subagents keep over time is stored separately, in `agent-memory/<name>/`. You can place the definitions and the memory in one project's `.claude/` directory or in the global `~/.claude/` directory, since each supports project and global scope.